**The Claude for Outlook model menu on Foundry direct**

On Foundry direct, the connection path in which the Claude for M365 add-in calls a Microsoft Foundry resource directly, the Claude for Outlook model menu shows what the add-in found when the user signed in. A deployment removed from the resource after that point stays in the menu until the user signs in again. The menu can therefore list a deployment that the resource no longer has.